The refusals and fallback feature (safety classifier declines, plus retries on another model) is marked stable on the Claude API, Amazon Bedrock, Amazon Bedrock (bedrock-runtime), Claude Platform on AWS, Claude Models on Google Cloud (Anthropic managed), Claude Models on Google Cloud (Google managed), and Microsoft Foundry. That makes seven platforms. Two of the retry approaches, server-side fallback and client-side fallback, remain in beta.